**To move a customer off the deprecated `org:billing_attribution` scope, my plan is to unlink them, create a fresh user profile, and start over. Sound right?**

Skip both the unlink and the new profile. In Claude Platform Linked billing (beta), moving such a customer to their own tokens calls for having them approve again. That means sending the customer through the same approval they completed when they first linked, using their existing user profile, and without unlinking them beforehand.

The scopes you request this time are `billing:attribution offline_access`. The customer's new approval is required: changing the app's settings is only the preparation. That preparation is turning on `billing:attribution` and **Offline access** on the OAuth app's **Permissions** tab in the Claude Console and making sure the app has a default workspace.